**Seeing the members of a workspace in the Claude API**

To find out who the members of a given workspace are, a caller of the Claude API sends a GET request to that workspace's `members` path. The ID of the workspace goes in place of `{workspace_id}`:

```
GET /v1/organizations/workspaces/{workspace_id}/members
```

This call is named List Workspace Members. The method matters, because a POST to the identical path is a different operation, Create Workspace Member. Both are part of the organization Workspace Members resource.